`BetaManagedAgentsBudget` and `BetaMonetaryAmount` are used together for a Claude Managed Agents (beta) spending cap, yet the Anthropic Rust SDK keeps them in different modules. The budget type sits in `anthropic::types::beta::sessions` with `SessionCreateParams` and `BetaManagedAgentsSessionAsyncToolsParams`. The amount type, whose value for a budget is in cents, sits directly in `anthropic::types::beta` with `BetaCurrency`.

```rust
use anthropic::types::beta::sessions::{
    BetaManagedAgentsBudget, BetaManagedAgentsSessionAsyncToolsParams, SessionCreateParams,
};
use anthropic::types::beta::{BetaCurrency, BetaMonetaryAmount};
```